**`/whiteboards/projects/{projectId}/whiteboards`**

The path `/whiteboards/projects/{projectId}/whiteboards` in the Zoom Whiteboard API controls which whiteboards a project holds. The Zoom plugin's Whiteboard reference lists two methods for it. `POST` moves whiteboards to the project named by `{projectId}`, and `DELETE` removes whiteboards from that project. Each method has its own operation ID, the name that identifies the call.

```
POST   /whiteboards/projects/{projectId}/whiteboards   Movewhiteboardstoproject
DELETE /whiteboards/projects/{projectId}/whiteboards   Removewhiteboardsfromaproject
```